**I put a managed settings file on my Mac, and it seemed to work in Claude Desktop's Code tab. Then our admin pushed settings from the console and most of my file stopped mattering. Is that a bug?**

That is the default behavior. In a Claude Desktop local session, meaning one that runs on your own machine, a managed settings file deployed to disk does apply. Managed settings pushed remotely through the admin console also reach local sessions, under two conditions: the session uses Anthropic's API, and it authenticates with an eligible login. When both hold, Claude Code by default ignores most of the file on disk.

If a setting in your file no longer takes effect, check whether your organization delivers admin-console settings to your login, and ask the administrator to set the key there.